Sometimes Claude Code fails to detect that a terminal supports hyperlinks, which affects whether an issue mention like `owner/repo#123` in Claude's reply can be clicked. You can decide the outcome yourself with one of two values. Choose `1` to get clickable issue links, or choose `0` to have the references stay ordinary text. The name to set is `FORCE_HYPERLINK`, so plain text corresponds to:

```
FORCE_HYPERLINK=0
```